Written communication tends to be sparse in information density, according to Rakuten's General Manager of AI for Business, Yusuke Kaji, whereas talking to an agent captures more detail about a problem. For that reason Rakuten gave its Claude Managed Agents deployment native mobile support, letting employees use voice and hand out tasks while on the move. Kaji said, "We democratized the telecom industry, and now, using this mobile network, we can democratize innovation with AI agents." The network he meant belongs to Rakuten Mobile.